An identical level name can mean a different amount of thinking after a model upgrade on Claude Platform. Claude Opus 5.6 thinks a different amount at a given level than Claude Opus 5.5 does, and it defaults to `medium`, one step under Claude Opus 5 and the Opus models before it. Values tuned for Claude Fable 5.1 likewise should not be copied to Claude Fable 5.2 or Claude Mythos 5.2. In each case the remedy is to retest the effort parameter's levels, using your own evals for the sweep.